Anthropic's October 30, 2025 article "Building AI agents for financial services" says the key to scaling AI agents across an organization is moving from point solutions, built one-off for individual problems, to shared infrastructure that serves multiple departments. Its example of a reusable foundation is a document processing capability. The same AI system that automates bank reconciliations and invoice processing can help compliance teams analyze regulatory documents and support various departments with financial data extraction.